Slower startup in new Claude Code cloud sessions can come from the setup script running every time rather than being skipped. An environment's cached snapshot usually removes that step after the first session. One reason the script can repeat in each new session is that it includes `with-network-secrets`, the command placed before an install or request that needs an API key or token stored as a network secret.